**Q: First week with Claude Managed Agents here. I can't find a "prompt" command in the `ant` CLI, so how does my text get to the agent?**

Your text travels as an event. A session, which you start with `ant beta:sessions create`, receives user input through an event of type `user.message`, and you post it with `ant beta:sessions:events send`. The `--session-id` flag takes the session `id` returned at creation. The `--event` flag holds the event itself, whose `content` list contains a `text` block with your words:

```bash
ant beta:sessions:events send \
  --session-id session_01JZCh78XvmxJjiXVy3oSi7K \
  --event '{type: user.message, content: [{type: text, text: "Summarize the benefits of type safety in one sentence."}]}'
```

Swap in your own session ID and your own `text` value.